The `id` attribute of each entry in `items`, as returned by the Anthropic Terraform provider's `anthropic_beta_claude_tag_bundle_targets` data source (public beta), is the identifier of a Bundle Target, which is a Bundle's attachment to a Slack channel or Slack workspace. It starts with `btgt_` and is opaque. No two Bundle Targets have the same `id`. The same Bundle and target always give the same one, including after a detach and a new attach.

```hcl
data "anthropic_beta_claude_tag_bundle_targets" "example" {
  bundle_id = "capp_..."
}

output "target_ids" {
  value = data.anthropic_beta_claude_tag_bundle_targets.example.items[*].id
}
```